**Can Claude narrow Polywhaler's big-trade feed down, say to one wallet or one category, and tell me whether the bets paid off?**

Yes to both, with conditions. The Polywhaler plugin for Claude returns the largest recent whale trades, meaning large prediction market trades on Polymarket and Kalshi. They can be filtered six ways: by market, category, side, size, wallet or date.

How a trade did is included once its market resolves, so that result depends on resolution. Each Polymarket buy also comes with a trade score, Polywhaler's 0 to 100 reading of that single buy. The score is described for Polymarket buys specifically, and it is an algorithmic estimate from public trading activity, not financial advice.